**Edit environment** is what you click when the Claude Console warns that your selected Claude Managed Agents environment blocks MCP servers. It opens the environment in a new browser tab. For a server reached through an MCP tunnel (Claude Platform, research preview), take the host shown on the server card's **Resolves to** line, such as `wiki.abcd1234.tunnel.anthropic.com`, and add it to **Allowed hosts** under **Networking**. Keep the **Allow MCP servers** checkbox unchecked, as recommended, then click **Save** and go back to the dialog box.